Before launching a 3D-printing troubleshooter on `claude-sonnet-5-5`, its maker wants proof that his code never edits earlier conversation content, which would make Claude's thinking blocks fail the Claude API's prefix check. The test has two phases. Both go through his own code and send the beta header `thinking-binding-controls-2026-08-01`.

Phase one shows the test can fail. He runs a session that makes Claude think and changes something on purpose, for example adding a `system` prompt on the third request only. He sets `thinking.block_binding.prefix_mismatch_behavior` to `"drop_block"`, with thinking type `"adaptive"`, so the response's `input_transformations` array lists all invalid blocks and doesn't stop at the first.

Phase two checks real behavior. He takes the deliberate change out, sets the value to `"error"` on every request, and runs real sessions. Any change his code makes in those sessions then fails the build with the 400 error.